**List Slack Workspaces and List Slack Channels: Slack ID filters**

List Slack Workspaces and List Slack Channels are Claude Tag API requests (beta, Claude Enterprise only) that can be filtered by Slack's own IDs to find an item's ID in this API. The first takes `slack_workspace_id`. The second requires `slack_workspace_id` and also takes `slack_channel_id`. SDK spellings differ:

| SDK | Workspace filter | Channel filter |
| --- | --- | --- |
| Java | `slackWorkspaceId` | `slackChannelId` |
| PHP | `slackWorkspaceID` | `slackChannelID` |
| C#, Go | `SlackWorkspaceID` | `SlackChannelID` |